Before a planning meeting, an IT director at a hospitality group has to summarize for his executives what options the company has for widening its use of Claude. He wants a short list that fits on one slide.

The Claude Marketplace, which Anthropic launched on September 23, 2026, gives customers three actions, and they make up his slide:

1. Add connectors and plugins. More than 2,000 were available at launch, including Atlassian, Google, Microsoft, Notion and Salesforce.
2. Buy agents and products. A portion of committed Anthropic spend can go toward Claude-powered software from companies such as CrowdStrike, Cursor, Harvey, Legora, Lovable and Snowflake.
3. Scale with service partners. A consulting partner or system integrator from the Claude Partner Network, such as Accenture, Boston Consulting Group or Deloitte, can help build an AI strategy and roll Claude out across the organization.